**I'm itching to write the Claude prompt for our ticket router. Is there homework I should do with the support team first?**

Yes. Before automating with the Claude API, investigate how the team routes tickets today. Useful questions include:

- Which criteria decide the SLA (service level agreement) or service offering a ticket gets?
- Does routing determine the support tier or product specialist that receives a ticket?
- What automated rules or workflows already exist, and in which cases do they fail?
- How does the team deal with edge cases and ambiguous tickets?
- How are tickets prioritized?

The more you know about how humans handle particular cases, the better you can work with Claude on the routing task.